On Sunday nights, a youth football coach writes match recaps for the parents. He knows some Ruby and would like a script that drafts one from the score, starting from nothing on his laptop.

The Anthropic Ruby SDK gives him access to the Claude API, and Bundler installs it:

```bash
mkdir claude-quickstart && cd claude-quickstart
bundle init
bundle add anthropic
```

In `quickstart.rb`, the first line requires the library, and `client.messages.create` sends the request with a model constant, a token limit and a list of message hashes:

```ruby
require "anthropic"

client = Anthropic::Client.new

message = client.messages.create(
  model: Anthropic::Model::CLAUDE_OPUS_5_6,
  max_tokens: 1000,
  messages: [{role: "user", content: "Write a cheerful recap of a 3-2 under-10s win."}]
)

message.content.each do |block|
  puts block.text if block.is_a?(Anthropic::Models::TextBlock)
end
```

After setting `ANTHROPIC_API_KEY` or signing in with `ant auth login`, he runs it with `bundle exec ruby quickstart.rb`.